Before lunch, a data analyst named Kwame asked Claude in Slack to chart a small CSV he had posted. An hour later the thread shows no result and no explanation. He wonders whether Claude ran into a problem and gave up without telling him.

In Claude Tag, which is Claude working inside a team's Slack channels, silence is not the normal sign of a blocker. If the work hits a wall, Claude usually says so in a reply. Some quiet is also ordinary, because for longer tasks Claude edits a checklist of steps in place and Slack sends no notifications for edits.

Kwame should open the thread and look for a reply describing a problem or for newly checked-off items. When a thread stays silent well past what the task should need, as an hour is for his small chart, he should treat it as a stuck session.